Two questions come up when connecting Claude Code to Jira and Confluence: how authentication works, and what happens to the permissions already set in those products. For one plugin in the Claude marketplace, the listed answers are OAuth 2.1 for authentication and respect for the user's existing Jira and Confluence permissions. That plugin is Atlassian MCP.